Kenji maintains a monitoring tool that labels every thread in an agent session with the saved agent definition behind it. For threads where the working model asked a stronger model for advice, his tool finds no such definition, and he suspects someone deleted an agent.

Nothing was deleted. In Claude Managed Agents (beta header `managed-agents-2026-04-01`), an advisor is declared as an entry in the `multiagent.agents` roster and is not created as a separate agent. No Agent resource backs a platform advisor, so an advisor thread's `agent` field is not the usual snapshotted agent. It carries the roster entry itself:

```
{"type": "advisor", "model": ...}
```

Kenji's tool should label these threads from that entry. In the Python SDK, `thread.agent.type` returns `"advisor"` and `thread.agent.model` returns the advisor model, such as `claude-opus-5`.